The Harvest plugin for Claude lets a user review four kinds of records: time entries, projects, tasks and invoices. The review covers what the user's own Harvest account already has access to. Because the plugin acts as the signed-in person, the records that it can show are limited by that person's role and permissions in Harvest.